A two-person studio builds a desktop photo-sorting tool. Tomas works on a MacBook and Ines on a Windows laptop, and both would like Claude to operate the app's windows by itself and no longer depend on their descriptions.

The capability they want is computer use, which lets Claude open apps, click, type and see the screen. Where they get it depends on the platform. In the Claude Code CLI it runs on macOS only, version 14 or later, and the session has to be interactive, so Tomas starts an interactive Claude Code session and enables it with `/mcp`. A Mac on an earlier macOS release doesn't qualify, and neither does a non-interactive session. Ines can't use the CLI feature on Windows. Computer use also exists separately in the Desktop app, which supports both macOS and Windows, and that is her route.